"We haven't upgraded the API version, so nothing should break," says the developer of a film subtitle translator while switching its model to `claude-opus-4-7`. The request still includes an old setting, `top_p`, added long ago to keep translations steady.

An older version does not protect that request. On Claude Messages API versions earlier than `2026-10-21`, Claude 4.7 and later models and Claude Mythos Preview can return a 400 error when a request sends `temperature`, `top_p` or `top_k`. Starting with `2026-10-21`, the error applies to every model. Removing all three parameters avoids this error on either version, and the desired consistency goes into the prompt. In Python:

```python
import anthropic

message = anthropic.Anthropic().messages.create(
    model="claude-opus-4-7",
    max_tokens=1024,
    messages=[{"role": "user", "content": "Translate into French, literally and in one short line: We leave at dawn."}],
)
```